When a backend developer moves from a marina-booking company to a new job, the operations manager deletes his Google Cloud access and closes the ticket. Nobody has a list of the agents he set up over the summer: one updating berth listings, another sending tide summaries on a timer.

The ticket needs one more task. The company runs Claude Managed Agents on Claude Models on Google Cloud (Anthropic managed), where access is checked only at creation of a session or deployment. His running sessions and his scheduled deployments (a beta feature) continue after the revocation.

Whenever a user is removed or a service account is rotated, review every session and deployment that the identity created. Stop an unwanted deployment by pausing, updating or archiving it. Stop an unwanted session by sending `user.interrupt` (no `user.message` after it), waiting for `idle`, and archiving or deleting it if it is no longer needed.